**Q: We run on Claude Platform on AWS. How do I fetch a work item from our self-hosted environment with curl? Same request, different host?**

Both the host and the authentication differ. For the beta Get Work Item endpoint on Claude Platform on AWS, you use AWS credentials instead of a Claude API key:

```bash
curl https://aws-external-anthropic.$AWS_REGION.api.aws/v1/environments/$ENVIRONMENT_ID/work/$WORK_ID \
    -H 'anthropic-version: 2026-10-21' \
    -H 'anthropic-beta: managed-agents-2026-04-01' \
    --aws-sigv4 "aws:amz:$AWS_REGION:aws-external-anthropic" \
    --user "$AWS_ACCESS_KEY_ID:$AWS_SECRET_ACCESS_KEY" \
    -H "x-amz-security-token: $AWS_SESSION_TOKEN" \
    -H "anthropic-workspace-id: $ANTHROPIC_AWS_WORKSPACE_ID"
```

`--aws-sigv4` and `--user` sign the request, and `$AWS_REGION` appears in both the hostname and the signing string. The session token travels in `x-amz-security-token`, and the workspace ID goes in the `anthropic-workspace-id` header. The response describes the work item, a unit of work in your self-hosted environment.